**A short new rule in a long chat**

Consider a support assistant that needs one more instruction after many turns. In Anthropic's Messages API test of October 20, 2026, on Claude Fable 5.1, Claude Opus 5.5, Claude Sonnet 5.5, and Claude Haiku 5.5, adding 25 tokens at either end of the system prompt read nothing from the cache and wrote all 101,000 tokens. Two placements instead read the full 101,000 and wrote just the 25: the end of the newest user turn, and a mid-conversation system message.